Before planning dashboards around spans for the events that your code sends to agent sessions, check which platform serves your requests. If it is Claude Platform on AWS, Claude Models on Google Cloud (Anthropic managed), or the Claude API, the Anthropic SDK can trace those requests with OpenTelemetry, whichever Claude model the agent uses. These three are the platforms whose availability listing includes SDK tracing of Managed Agents.